Forcing a new organization ID or user profile ID through a repeat Terraform apply costs Anthropic its access to an Enterprise Frontier Safeguards (EFS) S3 bucket that has already passed "Test setup", because the IAM roles get replaced. Unforced, the apply stops. The cause is the role names, which contain the first 20 characters of a SHA-256 hash over the bucket name and a string built from those IDs. That string is the roles' external ID: `anthropic-efs:<organization_id>:<user_profile_id>` when the bucket is for one customer, otherwise `anthropic-efs:<organization_id>`.